An employee who wants a company rule, benefit or procedure explained in everyday words can get that answer from a search of a connected knowledge base, or from handbook text supplied directly in the conversation. In Anthropic's anthropics/knowledge-work-plugins repository on GitHub, this task is handled by the human-resources plugin, specifically by its skill named policy-lookup, which looks up company policies and restates them plainly.